Pick a command by what your project is missing. When no shopping or merchant agent exists yet, run `/scaffold-commerce-agent`. When the agent needs an extra flow, use `/add-commerce-flow`. A missing eval suite calls for `/author-commerce-evals`, and an agent you already operate can be compared with the reference through `/review-commerce-agent`. All four come from the Claude Code plugin shipped with Claude for commerce, Anthropic's open-source blueprint, and between them they span the route from an empty start to an agent that has been tested.